**Q: Can a DNS answer slip past srt's address check by wrapping a blocked IPv4 address in IPv6? We run NAT64.**

Anthropic Sandbox Runtime (srt) decodes the standard forms. Its resolved-address check, which screens what an allowed hostname resolves to, judges IPv4-mapped, IPv4-compatible and IPv4-translated addresses, the NAT64 well-known prefix (`64:ff9b::/96`) and 6to4 (`2002::/16`) by the IPv4 address they embed.

Your NAT64 prefix matters, though. The local-use prefix `64:ff9b:1::/48` and network-specific prefixes are not decoded, because RFC 6052 allows the IPv4 address in several positions and the layout can't be recognised from the address alone. On such a network, list your prefix's translations of the ranges you deny, for example `<prefix>::a00:0/104` for `10.0.0.0/8`.